Copying a Managed Agents session's downloadable files onto disk takes five steps in the Anthropic Java SDK:

1. Make a folder with `Files.createDirectories(Path.of("session_files", session.id()))`.
2. Request the beta listing with `client.beta().files().list(FileListParams.builder().scopeId(session.id()).addBeta("managed-agents-2026-04-01").build())` and keep the result as `page`.
3. Loop over each `entry` in `page.autoPager()`.
4. Pass over any entry for which `entry.downloadable().orElse(false)` is false, since files you mounted are listed too.
5. Fetch the others with `client.files().download(entry.id())`, naming each local copy after `entry.id()`.

Outputs can take a few seconds to be listed once the session is idle.